A backend developer named Tomás has inherited a deployment of the Vercel self-hosted sandbox demo from Anthropic's claude-quickstarts repository. Before touching anything, he wants to know what happens between a user starting an agent session and code running inside a sandbox.

The entry point is a Vercel Function, `api/webhook.ts`. It receives Anthropic's `session.status_run_started` webhook and verifies the delivery with `client.beta.webhooks.unwrap()`. Next it drains the work queue of the self-hosted environment, the queue where sessions wait to be claimed. For every session it claims, the function takes four steps in order:

1. It acks the work item.
2. It creates a Vercel Sandbox.
3. It uploads `runner/runner.mjs` into that Sandbox.
4. It starts the runner detached.

The function handles intake and launch, and the session's tools then run in the detached runner inside the Sandbox.